A construction software vendor's internal portal calls many Claude admin URLs, but the throttling errors cluster on just two screens: the one showing cloud sessions sorted by latest change, and the one showing security status. Overall traffic is light.

The Claude Compliance API's shared 600 requests per minute is only one of its limits. Certain requests also count against another limit kept for each parent organization:

- The remote session endpoints (remote sessions run in the cloud) have a second request budget.
- `GET /v1/compliance/apps/sessions/remote` has a lower limit when the request uses `order_by=updated_at`.
- The Security posture endpoint has its own lower limit.

Running out of any one produces a 429, even with shared budget to spare. The portal should refresh those two screens less often and wait out `retry-after`. On the remote endpoints' second budget that header is always `1`, a minimum, so repeated 429s call for exponential backoff.